Purview sensitivity labels in Anthropic's Compliance API (beta, for Claude Enterprise organizations) are classifications such as Confidential that Anthropic reads from an uploaded file. Some content that reaches Claude only as text has no labels in file metadata, chat messages, or the Activity Feed. Examples include:

* Text from Claude connectors
* Word and PowerPoint files in a project on claude.ai
* Word and PowerPoint files in a chat where code execution is off